**Blocking or unlocking remote access to local Claude Code sessions**

Whether an organization can let people steer local Claude Code sessions from a phone or browser depends partly on its data configuration. Zero Data Retention rules Remote Control out. The HIPAA configuration allows it only after the organization has the unified HIPAA configuration. Turning the feature off deliberately is a separate matter handled by a setting, and the name of that setting is `disableRemoteControl`.